**Q: I've set up a few Claude plugins before, and I like to know what each one exposes before adding it. Which tools come with Thumbtack?**

The Thumbtack plugin for Claude, which helps users find and hire local pros (professionals for home projects), provides four tools. Its Claude marketplace listing names them as follows:

- `Search_home_service_pros`
- `filter_home_service_pros`
- `get_reviews_for_pros`
- `get_category_recommendations`

One detail of the spelling is worth noticing if you copy these names down: `Search_home_service_pros` is listed with a capital S, while the other three begin with lowercase letters. These four tools belong to an integration in which users ask about home repairs, maintenance or improvements and get matched with local pros.